**The five-step RAG flow in "Claude with Amazon Bedrock"**

The RAG (Retrieval-Augmented Generation) flow taught in the Claude Academy course "Claude with Amazon Bedrock" has five steps, carried out in Python on a sample report:

1. Chunk the text by section.
2. Generate an embedding, a numerical vector, for each chunk.
3. Store the embeddings in a vector database.
4. Generate an embedding for the user's query.
5. Search the vector database and retrieve the relevant chunks.

These steps make up the core workflow. Further optimizations can improve performance in real-world scenarios.